A SharedArrayBuffer error is one of the web-specific issues listed for the Zoom Video SDK in the troubleshooting reference of the Zoom plugin, a partner-built Claude plugin in the anthropics/knowledge-work-plugins repository. The reference gives missing headers as the possible cause. Its solution is to add COOP/COEP headers, meaning the two headers abbreviated COOP and COEP.